**How a meta-prompt produces test cases**

A prompt template is a prompt with placeholders in double curly braces, such as `{{QUESTION}}`, that receive values later. Testing one requires values, and Claude can write them. The Claude Cookbook notebook "Generate synthetic test data for your prompt template", published August 16, 2024, does this in Python through the Claude API. Its function `format_prompt_template_for_synth_evals(prompt_template, examples=None)` takes your template and surrounds it with a meta-prompt, meaning a prompt about a prompt. The meta-prompt asks Claude for one test case, which is a full, complete value for every variable.

The meta-prompt has three movements. It begins with context: your template appears between `<Prompt Template>` tags, a sentence explains that "variables" are placeholders to be filled in later, and the variable names follow inside `<variables>` tags.

Planning comes second, written in `<planning>` tags before any test data. Claude is told to summarize the template and state the goal of the user who created it. It is then told to take each variable in turn and consider what a paradigmatic, realistic value would look like. Part of that exercise is noting who supplies the value "in prod". A human end user might write it, or it might be downloaded from a website or extracted from a database. Length, format and tone are to be considered along with semantic content.

The output instruction closes the meta-prompt. Claude must return a `<variables>` block holding one tagged block per variable, with the value inside. For a customer support template with two variables, the requested shape is:

```
<variables>
<DOCUMENTS>
[full value]
</DOCUMENTS>
<QUESTION>
[full value]
</QUESTION>
</variables>
```